To analyze and manage ad placements on Facebook and Instagram (Meta Ads) from Claude, a user of the Windsor.ai for CRM & Pipeline plugin relies on its `facebook-ads` skill. For analyzing and managing Google Ads, down to metrics for a campaign, an ad group or a keyword, the matching skill is `google-ads`. Windsor.ai is the route to the ad platform in each case.